Several settings can keep a Claude Tag channel rule's environment from taking effect in a Slack channel whose name matches. The workspace or the **Slack** page may have an environment that was deleted or restricted to some members, which a rule leaves in place. The channel may be a public code channel, one dedicated to a single piece of work, whose originating channel has a setting that takes priority. Or the channel itself may have a value chosen, since no rule overrides a channel's own **Environment** setting.